An onboarding specialist at a clinic group, Wei, has a new hire's ten-digit provider number and an empty profile to fill in: credentials, specialty, office address and phone. He has been gathering these from several emails.

Claude's NPI Registry connector has a tool for this, `npi_lookup`, which retrieves a complete provider record from the CMS registry by National Provider Identifier (NPI). The record includes credentials (MD, DO, RN, PA-C and others), primary specialty/taxonomy codes, state license numbers, practice addresses, phone numbers and enumeration status. Wei can ask, "Look up the provider with NPI 1679576722 and show me the license numbers and states on their record," substituting his hire's number. The license numbers are what the provider reported, and they do not prove that a license is active. Wei confirms that point with the state licensing board.